**What error handling do I need around structured outputs when I switch to Claude Sonnet 5.6? I use the parse helper.**

Begin by upgrading to the latest version of your SDK. After that, cover two kinds of failure.

The first is parsing. In the Python and TypeScript SDKs, `client.messages.parse()` can raise a JSON error with Claude Sonnet 5.6, so catch it instead of assuming that structured outputs always parse.

The second comes from the API itself, which can return a 429 or 529 error when it compiles a JSON output schema. Retry requests that fail with either status. Alongside these, check the stop reason and use a JSON output only at `end_turn`.